**Lost to Follow-Up in the clinical-trial-protocol Skill's FDA Template**

The clinical-trial-protocol skill in Anthropic's anthropics/healthcare GitHub repository ships with an asset called FDA-Clinical-Protocol-Template.md. It is a suggested format for Phase 2 and 3 trials funded by the National Institutes of Health (NIH) and run under an FDA Investigational New Drug (IND) or Investigational Device Exemption (IDE) application. Section 7.3 of the template deals with participants who are lost to follow-up.

The definition has two parts. Participants are lost to follow-up when they stop reporting to scheduled study visits and also cannot be reached to complete all protocol-required study procedures. The template raises the matter because study validity is a potential issue when information important to endpoint evaluation is lost. A protocol should therefore describe the nature and duration of follow-up and its plans to minimize loss to follow-up and missing data.

Section 7.3 offers example text that authors customize as needed. In it, a participant counts as lost after failing to return for a number of scheduled visits that the author specifies and proving unreachable by site staff. When a required visit is missed, the site tries to contact the participant, reschedule the visit, counsel on the importance of keeping the assigned schedule, and ascertain whether the participant wishes to and/or should continue.

Before the label is applied, the example has the investigator or designee make every effort to regain contact: where possible, 3 telephone calls and, if necessary, a certified letter to the last known mailing address or local equivalent methods. The attempts should be documented in the medical record or study file. A participant who stays unreachable is considered to have withdrawn from the study, with lost to follow-up as the primary reason.